**Q: I edit my Claude Code mod constantly while developing. It starts a `$.clock.every` timer in `session.start`. Will old timers pile up each time the module reloads?**

They won't. Suppose the mod redraws on a schedule like this:

```javascript
on('session.start', async ($, e, next) => {
  $.clock.every(1000, () => $.ui.invalidate('ui.render'))
  return next(e)
})
```

After the module reloads, for instance because you edited it, the timer belonging to the old instance stops. The newly loaded instance of the module then starts a timer of its own, so your `ui.render` hook goes on being redrawn once a second by the current code.